Inviting a member, updating a member, and organizing teams and budgets are tasks that users of Pliant, a corporate card and spend management platform, can carry out from Claude. The Claude marketplace listing puts them in one line, "Invite and update members, organize teams and budgets," under the Members and teams feature of the Pliant connector.